**Questions about address formats in self-hosted Claude Managed Agents email settings**

A self-hosted Claude Managed Agents server sends its risk detection alerts through an SMTP server, and the alerts link back to the console on the server. The answers below cover how to write the host, port, sender and console address.

*Can `mail.host` hold `smtp.example.com:587`?*
No. `mail.host` (environment variable `CMA_MAIL__HOST`) is required and takes a hostname or an IP address without a port. The certificate that the SMTP server presents must match whatever you write there. On Docker Compose, give the full hostname.

*Where does the port go, then?*
It goes in `mail.port` (`CMA_MAIL__PORT`). The default is `587`, so you can omit the setting when the SMTP server listens on that port.

*My mail provider lists port 465. Will that work?*
It won't. The server connects only with STARTTLS, and setting `mail.port` to `465` stops it from starting. Use a port on which the SMTP server offers STARTTLS.

*May the sender read `Agent Alerts <cma-server@example.com>`?*
A display name isn't allowed in `mail.from` (`CMA_MAIL__FROM`). This required setting is the address that the emails come from, so write only `cma-server@example.com`.

*Is `https://cma.example.com/console` a valid `console.url`?*
It isn't, because `console.url` can't have a path. The value must use `https` and stop at the host, as in `https://cma.example.com`.

*Does plain `http` ever work for `console.url`?*
Plain `http` works in two cases only: a loopback address or `localhost`. Any other address needs `https`.

A settings file that follows these rules looks like this:

```yaml
mail:
  host: smtp.example.com
  port: 587
  from: cma-server@example.com
  recipients:
    - alerts@example.com
console:
  url: https://cma.example.com
```